**Q: Can someone break down the moving parts of the MCP chatbot in "Claude with Amazon Bedrock" on Claude Academy?**

The CLI chatbot project has three main components that work together:

- **The MCP client** handles user interaction and the chat interface.
- **The MCP server** provides the tools for document operations.
- **Document storage** is an in-memory collection of various file types.

MCP stands for Model Context Protocol. In practice, you type into the interface that the client manages, and the server's tools read or update the documents in storage. Keep in mind that having both a client and a server in one project is a teaching choice, as real-world projects typically implement just one.